More than one turn span for a single turn is normal in the OpenTelemetry trace of a Claude Managed Agents session with async tools (beta header `managed-agents-2026-04-01`). For example, a turn can run, go idle, and then run again before it ends. Since turn spans follow periods of `running`, the stretch before the pause and the stretch after it are traced separately. The idle point that splits a turn this way is `requires_action`.